Before trusting an AI-drafted handbook page, an employment lawyer at a hospital group wants to know what it reads first and in what order it works. In the employment-legal plugin of Anthropic's claude-for-legal repository, the `policy-drafting` skill tells Claude to start by loading the plugin's configuration file:

```
~/.claude/plugins/config/claude-for-legal/employment-legal/CLAUDE.md
```

From it Claude takes the jurisdictional footprint (the states and countries where the company has employees) and the handbook's location and format. It then follows five steps in sequence. First it scopes the policy. Second, it runs a jurisdictional scan across the footprint. Third, it drafts the core policy. Fourth, it writes state supplements where the rule differs. Fifth, it cross-checks the result. Loading the file first matters because the scan depends on the footprint and the cross-check compares against the handbook.